A warehouse supervisor wants an internal app that stores shipments, reacts when a status changes and talks to the company's own API. His IT colleague asks whether Claude can handle data and behavior or only the screens.

The tool list of the Bubble MCP, the beta connection that lets Claude build apps on Bubble, shows coverage beyond screens. Its tools for data include `create_data_type`, `create_field`, `create_option` and `bulk_create_things`. For logic there are `create_event`, `create_action`, `create_conditional`, `create_custom_state`, `create_global_expression` and `change_workflow_item_type`. API connections are served by `create_api_call` and `create_api_collection`. These match what Bubble says Claude can do: build the logic a user describes and connect an app to other services such as the user's own API. The supervisor can then read that logic as plain-language steps in the Bubble editor.